**Q: My html-plan page has a code snippet with a real downside that the reader ought to think about before approving. I believe `doc-note` is the right way to call that out, placed right under the snippet. Correct?**

Yes. In the html-plan plugin from the anthropics/claude-plugins-community repository, `doc-note` goes under an exhibit (the mockup, schema, code slice or similar block that backs a claim) to flag a risk the reader should weigh. The skill's blocks reference gives its form as:

```html
<doc-note tone="info|warn|risk|ok|idea"><strong>Risk</strong> One or two sentences.</doc-note>
```

Choose one of the five tones (`info`, `warn`, `risk`, `ok` or `idea`), lead with a bold label, and keep the body to one or two sentences.